Once a quarter, the enablement lead at an architecture firm emails staff and asks them to paste in whatever standing directions they have given Claude, so that good examples can go into a training deck. Half the staff never reply.

If the firm is a Claude Enterprise organization, the Compliance API can replace the survey. `GET /v1/compliance/organizations/{org_uuid}/user_preferences` returns the instructions that current members of one organization saved for Claude. It covers two settings: **Instructions for Claude** in claude.ai, returned as `conversation_preferences`, and **Global instructions** in Cowork, returned as `cowork_global_instructions`.

The endpoint is in beta and is available only for Claude Enterprise organizations. It needs a Compliance Access Key with the `read:compliance_user_data` scope. The `read:compliance_org_data` scope does not grant access here, and a key that lacks `read:compliance_user_data` receives 403 Forbidden.